**I thought Claude Code cloud sessions were only for writing code. Can they deal with our stale docs too?**

They can. A Claude Code cloud session, which runs on cloud infrastructure using your GitHub repositories, can generate new technical documentation or update what you already have. That includes README files, API documentation, code comments, and user guides. The workflow matches any other cloud task: choose the repository, describe what you want written or revised, and review the changes when Claude has finished. Say what should change and what should stay the same, so that Claude doesn't need your guidance partway through the job.